**Who renews an expired OAuth access token for my MCP connection, me or the platform? And how would I find out if renewal breaks?**

The platform does it for `mcp_oauth` credentials. Claude Managed Agents (beta) periodically re-resolves the credentials held in vaults, its stores of per-user secrets, and for an `mcp_oauth` credential that step also refreshes the access token if it has expired.

When the refresh doesn't succeed, a `vault_credential.refresh_failed` webhook event is emitted. It signals that the credential cannot be refreshed, either because the refresh token is invalid or because the OAuth server returned an irrecoverable error. Subscribe to that webhook to be told. To look into the cause afterward, call `POST /v1/vaults/{vault_id}/credentials/{credential_id}/mcp_oauth_validate` and check the `status` it returns.